An agent in Claude Managed Agents that has to work on a repo and call an MCP server needs more than its own definition. The repo, like any files or memory stores, is supplied as a resource attached at startup. The credentials for MCP are referenced through vault IDs. The exchange of events in and out forms the conversation. All three of these are carried by the Session, the stateful interaction served at `/v1/sessions`.